**Q: I'm new to contract work. Why would an AI review tool make tiny edits to a vendor clause when it could just write a clean replacement that says what we want?**

The `/vendor-ai-review` skill in Anthropic's ai-governance-legal plugin (claude-for-legal repository) tells Claude to edit at the smallest possible granularity because a redline, the marked-up set of changes proposed to the other side, is "a negotiation artifact, not a rewrite." According to the skill, replacing a clause wholesale signals "we threw out your drafting." It is aggressive, makes the counterparty re-read the whole clause, and discards the parts of their drafting that were fine. Surgical edits, such as striking a word, inserting a phrase or restructuring a subclause, signal "we have specific asks" and are faster to read, understand and accept.